`search_docs` and `get_doc` are the two tools to look for when an agent session needs to read Claude Platform documentation. Both come from the Claude Platform docs MCP server, the recommended means of fetching the current pages on platform.claude.com. The same server also provides `get_navigation` and `get_api_endpoint`, which makes four tools in all. If `search_docs` and `get_doc` are available in the session, the agent should use them. A web fetch tool or `curl` is reserved for cases where these tools are missing or a call to one of them fails.